**Worked example: one member, two custom roles in Claude Enterprise**

Priya works in a Claude Enterprise organization and belongs to two groups, each assigned a different custom role. Model A, Model B, and Model C stand in for three non-Haiku Claude models. The organization has enabled A and B and disabled C.

An admin configured each role by opening its "Models" tab, switching models on or off under Model access, choosing a maximum effort level with the gear icon next to a model, and clicking "Save." An effort level determines how much computation is applied per response: higher levels give more thorough responses and consume more usage. Assume Model A supports effort settings, since some models don't and the available levels differ by model.

- The Research role grants A and B, and caps A at the same level as the organization's cap.
- The Support role grants A only, and caps it one level lower.

**Which of the three can Priya use?** Model access across roles is additive, so she gets A and B. Support's lack of B removes nothing.

**Could either role add Model C?** No. C appears in the role's "Models" tab but can't be switched on until it is enabled for the organization, because the organization setting is the ceiling.

**What is her effort cap on A?** The highest cap among her roles applies, which is Research's. It could never exceed the organization's cap for A.

**Could B be Support's default model?** Not as configured. A role's default must be a model that the role grants.